**Q: Session export in Claude Desktop only grabs the last 30 days, right? Did anything else about importing change recently?**

That default is out of date. For third-party (3P) deployments, Claude Desktop v2.42304.0 (2026-10-15) changed session export in Settings > Import & export to cover everything by default instead of the last 30 days. The export also began listing what the file includes and what it leaves out, and importing a Claude Desktop export file started on everything too.

One more import change shipped in that release, among the Cowork changes: Settings › Import stopped offering the third-party app's local MCP servers to organizations under the HIPAA restriction.